**Q: I handle patent disputes. Before I try `/claim-chart --patent` from Anthropic's litigation-legal plugin, am I right that I need both the patent number and at least one asserted claim?**

Yes, patent mode requires both. It has three sub-modes: `--infringement`, `--invalidity`, and `--review`. Once the inputs are supplied, the skill (in the anthropics/claude-for-legal repository) tells Claude to do three things before mapping. Claude is to parse the asserted claims into elements, flag disputed terms for construction, and apply any Markman order, which is a court order construing the claim terms. The elements are then mapped against the target, with every cell pin-cited.